The Unbounce Landing Page Builder plugin for Claude, which authors and manages Unbounce landing pages through Unbounce MCP, ships with one connector and four skills. The connector is called Unbounce and connects to `mcp.unbounce.com`. The skills are `mcp-ai-builder-authoring`, `mcp-feedback`, `mcp-modernize` and `mcp-page-authoring`, covering AI Builder v1 pages, feedback on the tools, modernizing imported Classic variants, and authoring Classic pages from HTML/CSS/JS respectively.